**Comparing Fable, Opus and Sonnet in Claude Code**

Lydia Hallie's July 7, 2026 article on choosing a model and effort level in Claude Code, which names Claude Fable 5 as an example of a larger model, compares three Claude models to three kinds of professional. The effort level, a setting for how much work Claude does per request, decides how much time any of them spends on the task.

| Model | Role in the analogy | Example pairing |
|---|---|---|
| Fable | A specialist who has seen problems almost no one else has | Even at low effort, it glances at a problem everyone is stuck on and spots what no one else would. |
| Opus | The expert | Low effort resembles five minutes with someone who knows patterns and gotchas absent from the codebase but reads the code quickly. |
| Sonnet | A really good generalist | High effort resembles a whole afternoon of reading, running things and double-checking, with less "I've seen exactly this before" recognition. |

Hallie says none is universally better. Model is roughly how capable, effort is roughly how thorough, and most real tasks need some of both.

Larger models fit genuinely hard problems such as subtle bugs, unfamiliar domains and architecture decisions, and they cope better with ambiguity; smaller models succeed when specific instructions direct execution. On routine work at equal effort, a larger and a smaller model will both generally get it right, but the larger one spends more tokens on extra verification at a higher per-token price. Moving down for routine stretches saves money at no quality cost.

Fable pulls furthest ahead on long, multi-step work. In Anthropic's testing it finished jobs that Opus and Sonnet can't reach at any effort level. It also costs the most per token, so Hallie advises reserving it for work that needs it.